After acquiring a smaller competitor, a pest-control company inherits a second Slack workspace. The developer handling the merger plans one script that does everything: link the new workspace to Claude, then give each technician channel its instructions.

Only the second half belongs in the script. The Claude Tag API (beta, Claude Enterprise organizations only) configures and audits Claude Tag, which is Claude acting as a teammate in Slack, but some tasks stay in claude.ai. Connecting a Slack workspace is one of them.

The order therefore matters. Someone first connects the acquired workspace in claude.ai, and the script runs afterward. The same prerequisite holds for a company starting from nothing: Claude Tag has to be set up with at least one Slack workspace or Enterprise Grid before the API is used.